Two big tool replies can end very differently on a self-hosted Claude Managed Agents server. Take one of 5 MiB and one of 9 MiB, both from a Model Context Protocol (MCP) server. The smaller one can be stored, though the model may see just a portion of it. The larger one never becomes a result for the model, which is handed an error. The dividing line is 8 MiB: long results up to that size are subject to shortening, and responses above it are subject to refusal.